For a language-tutoring app, an engineer wants to read a field she noticed in a Claude API reply, but the Java `Message` class has no getter for it. Her plan is to bypass the client and parse the HTTP body by hand.

The Anthropic Java SDK makes that unnecessary. Properties that the API returns but that aren't documented are available from `_additionalProperties()` on the response object. The method returns a `Map<String, JsonValue>`, keyed by property name, where `JsonValue` is the SDK's type for an arbitrary JSON value.

```java
import com.anthropic.core.JsonValue;
import java.util.Map;

Map<String, JsonValue> additionalProperties = client
    .messages()
    .create(params)
    ._additionalProperties();

JsonValue secretPropertyValue = additionalProperties.get("secretProperty");
```

Here `client` is an `AnthropicClient`, `params` is a `MessageCreateParams`, and `"secretProperty"` stands in for the real field name. She keeps the typed client and looks the field up in the map.